Assertion flattening, for example extracting "No chest pain" as chest-pain-present, is described by the `failure-modes.md` file of Anthropic's clinical-note-extract skill as "a labeling problem, not a detection problem". The file says the model usually finds the negated or hypothetical mention in the clinical note and then reports it under the wrong polarity. A fixed assertion taxonomy, documented in the skill's `assertion-classes.md`, forces the distinction.